`stream.request_id` holds the request ID for a stream created with `client.messages.stream()` in the Anthropic TypeScript SDK. There are two places to read it: inside a `text` event handler, or once `await stream.finalMessage()` has finished. It is needed because a message built from a stream has no `_request_id`, the property that most methods set on their returned object.

```typescript
const stream = client.messages.stream({
  max_tokens: 1024,
  messages: [{ role: "user", content: "Hello, Claude" }],
  model: "claude-opus-5-6"
});

await stream.finalMessage();
console.log(stream.request_id);
```